**The `xlsx`, `docx` and `pdf` Agent Skills**

`xlsx`, `docx` and `pdf` are pre-built Anthropic Agent Skills in the Claude API that create spreadsheets, write Word documents and generate PDFs, respectively. They use the same Messages API request shape as the PowerPoint Skill. Only `skill_id` and the prompt change, and the code execution tool stays enabled. This Python SDK request makes a sales tracker:

```python
response = client.messages.create(
    model="claude-opus-5-6",
    max_tokens=16000,
    container={
        "skills": [{"type": "anthropic", "skill_id": "xlsx", "version": "latest"}]
    },
    messages=[
        {
            "role": "user",
            "content": "Create a quarterly sales tracking spreadsheet with sample data",
        }
    ],
    tools=[{"type": "code_execution_20260521", "name": "code_execution"}],
)
```